A company can create only a limited number of central focal points, and AI built into an individual tool is sometimes useful just for work inside that tool. That was the reasoning Cyera's VP of AI, Steve Klementowski, gave for why the company's Claude setup is hard to reproduce with built-in AI features. By his count, 40 tools were connected to Claude at Cyera, along with four or five MCP (Model Context Protocol) servers the company built in-house.